**New to this: do I configure Enterprise Frontier Safeguards entirely inside the Google Cloud console?**

Not quite. For Claude Models on Google Cloud (Anthropic managed), the Google Cloud console is your entry point, and from it you open the Claude Console, where the setup of Enterprise Frontier Safeguards (EFS, in beta) takes place. The work falls into three parts, in order:

1. Add your cloud resources, meaning the storage bucket and the encryption key.
2. Switch EFS on for a workspace.
3. Check that the setup is right.

Settle your plan before starting on part 1, including which workspaces will use EFS, because certain choices are permanent once made.